Omar administers developer tools at a company on Anthropic's Enterprise plan. Minutes after he announces Claude Code, someone replies in the team channel: "Wait, where does my code go?"

His answer has two parts. The first concerns the path the data takes. Claude Code runs on the developer's own machine and talks directly to Anthropic's API, sending context there for inference. No third-party servers sit in between.

The second concerns training. Under the Enterprise plan, Anthropic does not use the customer's code or prompts to train its models. Omar names the plan in his reply, because the training statement is made for Enterprise and that is what his company has. He saves the short answer so he can paste it the next time a colleague asks.